**A 200 status that says nothing about edited history**

A team checking whether Claude rejects stale `thinking` blocks might submit edited conversations in bulk, see 200, and conclude that the preserved-thinking check is off or was passed. That conclusion is unsupported. Proof of the enforced path comes from the self-test of the probe script `drop_block_probe.py`, which replays a deliberately edited conversation and must use a test key, not production traffic. The status misleads here because one interface returns 200 with or without the check's error: the Message Batches API.